# Migration checklist: the Claude Code self-hosted runner at 2.1.348

Claude Code 2.1.348 (December 15, 2026) shipped four changes to the self-hosted runner that were marked breaking. One concerned a flag. The other three concerned git reads in sessions without workspace trust.

**Nested model access**

- [ ] Find every use of `--nested-model-access`. The release returned the flag to the way it worked in 2.1.346, which means no nested model access under server-managed settings or under Anthropic-managed git.

**Git filters**

- [ ] List the filters that your clones use. Git reads without workspace trust began to skip most of them, though not plain Git LFS. Diffs can fail or show false edits as a result.
- [ ] Identify partial clones, which may need a full fetch.

**Repository layout and prompts**

- [ ] Look for a symlinked `.git/index` or a symlinked `.git/objects` entry. The same reads were changed to fail on either one.
- [ ] Expect the reads to ask first in three cases: for `git ls-remote`, after a prefix like `timeout`, and on Windows.

**Your own `git` wrapper**

If you put a wrapper in front of `git`, the release changed what these reads need from it:

- [ ] It must allow `--exec-path`.
- [ ] It must allow `rev-parse` and `config`.
- [ ] It must pass on `PATH`.
- [ ] It must pass on the `GIT_*` variables.

The filter, layout and wrapper items apply to git reads made without workspace trust, so start with the sessions that run in that state.